**Q: I'm new to srt-proxy. How do I tell whether my request was blocked by policy, by the host list, or by something breaking?**

Read the `X-Deny-Reason` header. In proxy-only mode, every refusal that srt-proxy (Anthropic Sandbox Runtime's standalone proxy) answers itself carries one. The decider is the separate process that supplies host lists and rules on requests. Four codes cover these cases:

- `host_not_allowed` (403): a CONNECT or request to a host outside the decider's lists, or one that the parent proxy answered with `403 unlisted`.
- `decider` (the decider's own status): the decider denied the request.
- `decider_unavailable` (503): no verdict came in time, or the decider is gone.
- `address_not_allowed` (403): the target resolves only to addresses the proxy may not dial.